# Design note: Auto mode behind a gateway in Claude Desktop on 3P

Auto mode lets Claude decide which actions need approval. In Claude Desktop on 3P (third-party), the boolean key `autoModeEnabled` ("Allow Auto mode", since 1.10628.0) controls where it is offered.

| Value | Effect |
| - | - |
| Unset | Auto mode is offered in Code only |
| `true` | The Claude tab gets it as well |
| `false` | Auto mode is not offered |

New Code sessions normally start in Auto mode unless the key is `false`. To check risky actions, Auto mode sends session details, folder paths and a user name for instance, to the organization's provider. A gateway must forward both the check and its result.

**While the built-in check lasts.** Claude Code has a built-in safety check that steps in until Anthropic ends it. The gateway has to accept the model that the check uses, which by default is `claude-sonnet-5`.

**After the built-in check ends.** The design should allow for three behaviors:

1. Where Auto mode is allowed, other modes can also send those session details, for browser actions.
2. When a needed check in Auto mode gets no result, Code asks the user or refuses the action. The Claude tab and scheduled tasks refuse.
3. Setting `autoModeEnabled` to `false` does not stop all checks. The provider still checks the Claude tab's Manual shell commands, except on older Bedrock models and on gateways with server-side checks off.